**Q: Coming from other chat APIs, I expected to resend a list of role/content messages. What does a follow-up from the user look like in a Managed Agents session, and can it go out mid-tool-call?**

In Claude Managed Agents (beta, header `managed-agents-2026-04-01`), user input is an event sent to the session. Its type is `user.message`, and its `content` is a list of blocks. In Python, with `client = Anthropic()` and your `sesn_...` ID in `session_id`:

```python
client.beta.sessions.events.send(
    session_id,
    events=[
        {
            "type": "user.message",
            "content": [{"type": "text", "text": "While that runs, draft the release note."}],
        }
    ],
)
```

On timing, yes. If the session has async tools turned on, which lets your client run a custom tool in the background, you can send this event while that tool call is still running, before you've returned its result.